**Q: `stop_reason` is `refusal` but there's a `tool_use` block in the content. Run it or skip it?**

Skip it, always. A refusal on the Claude API can cut a `tool_use` block off partway through its input, so the block you see may hold incomplete arguments and must never be executed. In a manual Python streaming loop, a refusal is one of three normal exits, along with `end_turn` and a response that has no `tool_use` blocks:

```python
response = stream.get_final_message()
# pause_turn and schema_enforcement_failed are handled before this point
tool_uses = [b for b in response.content if b.type == "tool_use"]
if response.stop_reason in ("end_turn", "refusal") or not tool_uses:
    break
```

Testing only `not tool_uses` misses your case, since the list is non-empty. The `stop_reason` test is what ends the loop before any tool code is reached.